**Which sessions can get an agent paused automatically?**

*Before we enable automatic pause in self-hosted Claude Managed Agents risk detection, I'd like the criteria and who can reverse it.*

A session counts toward automatic pause when all three of these hold:

1. Its risk level is **High risk**.
2. It was created in the last 24 hours.
3. It hasn't been dismissed.

Only an administrator can turn automatic pause on. Plan for the reversal too. Normally, anyone who can update an agent can pause and resume it, but an agent paused by risk detection, or by an administrator, can be resumed only by an administrator. A developer with update rights would need an admin to bring that agent back.